While Model Context Protocol (MCP) SDKs move their resource-not-found error to `-32602`, a client may meet servers that still answer with the older `-32002`. A client that needs to tell a missing resource apart from other failures SHOULD therefore accept either value as resource not found for the length of the transition. This guidance is the second step of the migration path in SEP-2164, "Standardize Resource Not Found Error Code", a Final proposal dated 2026-01-28.